**I switched the Claude app's display language to French, but voice mode still talks in the Spanish I picked earlier. Is that a bug?**

That's expected behavior. Once you've chosen a language for Claude's voice mode, the spoken-conversation feature, changing the app's display language leaves that choice alone. Before any voice language has been chosen, voice mode may start in your device's language. To get French, either update the voice language setting (on mobile it's in Settings > Voice and dictation, then "Language" under Voice mode) or ask Claude to switch languages in the middle of a voice conversation. Both French and Spanish, like all voice languages besides English, are in beta.